Kwame, a plant geneticist, has been copying rows out of his expression spreadsheet and pasting them into the chat with Claude a few dozen at a time. The table has thousands of genes, and he keeps losing track of which rows he has already sent.

File upload in Claude replaces that workaround, and there are two ways to do it. He can click the (+) button in the chat bar and browse through his files, or he can drag the files and drop them into the chat box area.

For genomic analysis, the files to upload are CSV or TSV files holding differential expression results, normalized counts, or other quantitative genomics data. With the file attached, Kwame describes what he wants to explore, and Claude uses the data for computational analysis and visualizations.